**The "present and plausible" test for eval metrics**

"Present and plausible" is the standard that each metric on each result row must meet before a number from a Claude app eval is reported. Four patterns fail it:

- `cost_usd` equal to `$0.00`
- `latency_s` equal to `0.0`
- `usage` left empty
- a metric holding one constant value across all cases

Such values are almost never genuine measurements. The check applies wherever numbers appear, whether in chat, in `metrics.md` or in `report.html`.